**Q: First time using the Anthropic Python SDK for Claude Enterprise cost data. If I ask for cost grouped by person, what comes back, and do I have to sort it?**

The Usage and Cost Analytics API returns one row per member, and the default order is already highest spend first.

```python
client = anthropic.Anthropic()

cost_rows = client.beta.organization.analytics.cost.list(
    starting_at="2026-06-01T00:00:00Z",
    actor_types=["user_actor"],
    group_by=["actor"],
    limit=1000,
)
```

Each row identifies the member with `group.actor.user_id` and `group.actor.email_address`. The spend is in `cost.amount`, expressed in minor units (such as cents) of that row's `cost.currency`, so check the currency before formatting the number. Your Admin API key needs `read:analytics`, and covering the whole organization means going through every page.